**Q: Two teammates hit two errors in Slack today. One saw "Claude is having trouble starting sessions right now. Try again in a minute." The other saw "You don't have permission to start a session here." Same underlying issue?**

They have separate causes. The first Claude Tag message means that the service that runs sessions is briefly unavailable, and retrying is the fix. The second means that a permission check refused to start the session. Read that one in full, because when Claude knows which check failed, the message names it. Both are specific messages that Claude posts when it can identify why a session didn't start, in place of the generic "Something went wrong starting a session" notice.